**`capabilities.async_tools`**

`capabilities.async_tools`, in the Claude API's beta Models API, reports whether a model accepts async tools. That covers three things: the `wait_20261101` tool, a `tool_result` whose `status` is `running`, and later results for the same tool call. When its `supported` value is false, the model answers a request using any of these with a 400.

```json
{
  "capabilities": {
    "async_tools": { "supported": false }
  }
}
```